**Will Anthropic keep resending until my endpoint recovers?**

No. After a failed delivery, Anthropic makes a few more attempts spread across the next few minutes, and once all of them have failed the event is dropped. A deployment that takes your receiver down briefly can therefore cost you events, and you should catch up on missed events afterward. This is the retry behavior of organization webhooks, the Claude API beta feature that sends events about your organization to endpoints you register.